**Credential change entries for Claude Tag channel managers**

Credential changes are one category in the organization's audit log for Claude Tag, which is read through the Compliance API. Each credential that a channel manager (a person delegated to configure an assigned Slack channel) creates, updates, rotates, or deletes is recorded. The entry names the Slack workspace and channel the credential was for, along with the roles that granted the permission. Those roles let an admin tell a channel manager's change from an Owner's. Secrets are never included.